The Claude apps gateway includes spend caps for Claude Code. Administrators can set limits over three periods: daily, weekly, and monthly. Limits can be applied at three scopes, namely per organization, per group, or per user. The gateway is Anthropic's self-hosted control plane for Amazon Bedrock and Google Cloud, and spend caps sit beside its identity, policy, telemetry and routing functions.